**Proving ownership of a crate in the MCP Registry**

To show that a crates.io crate belongs to the server being published, the author writes the server's name into the crate's README. The MCP Registry, which is in preview, inspects that README as the HTML that crates.io renders and serves from its static CDN, and the name it finds must equal the `name` in `server.json`. If `server.json` has `"name": "io.github.username/widget-mcp"`, the visible README text, not an HTML comment, needs this `mcp-name:` token:

```markdown
- MCP Registry name: `mcp-name: io.github.username/widget-mcp`
```